`database.url` is the fallback setting for finding the connection string in a Kubernetes restore of self-hosted Claude Managed Agents. It's used when `migrate.database.url` isn't set in the server values file; when that one is set, take the string from there. The string names the `<database>` and `<role>` values that the restore commands use. Adjust it before use: leave the password out, because the command prompts for it, and make any certificate path refer to a copy on the machine running the command.